**Tuning speed, depth, drafts and model in a Claude Security CI scan**

Faster scans are available for a higher price by setting `fast_mode: "true"`, and a harder search, which also costs more, comes from `change_scan_effort: high`. To have draft pull requests scanned too, set `scan_drafts: "true"`; to choose the model, set `model`, as in `model: opus`. All four are optional inputs, enabled by uncommenting them in the sample pull request workflow for the GitHub Action of the Claude Security plugin for Claude Code.